**No EFS, but we still want our own key**

*Question: I've created a key in Google Cloud KMS and assumed any Claude Platform organization could just plug it in. We don't have Enterprise Frontier Safeguards. Are we stuck?*

You aren't stuck, but creating the key isn't enough. Your organization first has to be given access to customer-managed keys (CMEK), the feature that lets Anthropic encrypt your data with a key you hold. That access comes through Enterprise Frontier Safeguards (EFS, in beta) or through Enterprise Data Controls.

Without EFS, you have two options: contact your Anthropic account team about CMEK access, or apply for Enterprise Data Controls.